Hana attached skills to her agent, ran it on her own hardware, and found it behaving as though it had none, with only a failed download in the worker's log. That is expected in the claude-quickstarts NVIDIA OpenShell demo. Its `policy.yaml` contains no route for the skills API, so the worker cannot fetch them; it logs the failure and continues without the skills.

Her first instinct, adding the missing route, may not be enough. The sibling `docker-memory/` demo in the same repository found that the skills API refuses the session token, which is the only credential a sandbox holds. The OpenShell demo's README advises baking the skill files into the image instead, which means adding them through the demo's `Dockerfile`.